Tomás, a data engineer at a museum, uses Claude Code on Google Cloud and has telemetry turned off. He would like help describing his environment to auto mode, but he wonders whether the guided tool for that will run in a setup like his.

The tool is the `/auto-mode-setup` command, and Anthropic's Claude changelog covers both of his conditions. According to the changelog, the command works in sessions on Amazon Bedrock, Google Cloud, and Microsoft Foundry. It also works behind the Claude apps gateway, and it works with telemetry turned off.

Tomás can therefore leave telemetry off and run `/auto-mode-setup` in his Google Cloud session. The command reads his project and his recent sessions in it, then drafts `autoMode.environment` entries, the settings that tell the auto mode classifier which repos, buckets, and domains he trusts.